**Does "task design" in an eval audit mean the runner code that sends requests to the Claude API?**

No, that scaffolding falls under harness design. Task design checks concern the cases themselves, and they ask three things: what is being asked, what counts as correct, and whether the set as a whole can distinguish between the systems being compared. The third point is about the collection and can't be judged from one case alone. Each case might be clearly worded with a correct reference answer, yet if every Claude prompt or configuration you test scores the same on the set, it can't tell you which one is better.